**Q: We care a lot about traffic from Google's AI answers now. Can the Windsor.ai for Organic Traffic plugin for Claude show those clicks, or only classic search numbers?**

It covers both, according to its Claude marketplace listing. From Google Search Console, the Windsor.ai for Organic Traffic plugin shows clicks, impressions, CTR (click-through rate) and position, broken out by query and by page. It also shows branded and non-branded queries. On the AI side, the listing says it reports clicks from Google's generative AI features and names three of them: AI Overviews, AI Mode and Discover.